Retries in the Anthropic Rust SDK, the beta client library for the Claude API, are on by default for certain errors. The SDK retries up to two times, which makes three attempts in all. The errors covered are connection errors, timeouts, 408 Request Timeout, 409 Conflict, 429 Too Many Requests, and 5xx server errors.